Aisha maintains two agents for a logistics firm, one in TypeScript and one in Python. She wants both to print a warning at startup when an outside service won't be available for the run.

In the Claude Agent SDK, the `init` system message lists each Model Context Protocol (MCP) server with its status. Servers marked `"failed"` or `"needs-auth"` won't be usable, so she filters for those two values inside the message loop. In TypeScript:

```typescript
if (message.type === "system" && message.subtype === "init") {
  const unavailableServers = message.mcp_servers.filter(
    (s) => s.status === "failed" || s.status === "needs-auth"
  );
}
```

In Python:

```python
if isinstance(message, SystemMessage) and message.subtype == "init":
    unavailable_servers = [
        s
        for s in message.data.get("mcp_servers", [])
        if s.get("status") in ("failed", "needs-auth")
    ]
```

A non-empty list triggers her warning. Servers still `"pending"` are left out, since that status isn't a failure on its own, and they need a later status check.